A backend engineer named Marco is logged in to GitHub's command-line tool, `gh`, on his laptop, yet setting up the GitHub app from Claude Code stops with `Single sign-on authorization needed`. His employer's organization enforces SAML single sign-on, and his GitHub CLI token has never been approved for it.

The repair is to re-authorize the GitHub CLI login with two scopes, `repo` and `workflow`:

```bash
gh auth refresh -h github.com -s repo,workflow
```

When GitHub prompts for single sign-on, Marco authorizes the organization. He then returns to Claude Code and runs `/install-github-app` a second time, because the wizard checks repository access with the GitHub CLI before setup. These steps are for a GitHub CLI login; someone who uses a personal access token in `GH_TOKEN` authorizes that token on GitHub's token settings page.